**Keeping a task open with JSON output**

A Claude Code hook can leave a task open and send Claude back to work through structured output instead of an exit code. The handler returns an object with two fields: one gives the verdict, and the other carries the explanation that Claude receives. On the `TaskCompleted` event, which runs when a task is being marked complete, these are `decision`, set to `"block"`, and `reason`:

```json
{"decision": "block", "reason": "Lint errors remain"}
```